After many rounds of an agent loop, a `messages` array may hold many copies of the same system reminder while the model reads just the latest. Every copy that has a later user message after it has been cleared by the Claude API. It stays in the array, hidden from the model and free of input-token cost. This is how turn-scoped system messages work: `role: "system"` entries marked `clear_at: "next_user_message"`, in beta, with the required header `mid-conversation-system-clear-at-2026-08-21`.